"Invalid Base64 padding" is a conformance test case in MCP's SEP-2243 (HTTP header standardization for the Streamable HTTP transport, created 2026-02-04). Its input has the `=?base64?` prefix and the `?=` suffix, but the encoded text lacks its padding character:

```
=?base64?SGVsbG8?=
```

The server MUST reject the request with HTTP 400 and the `HeaderMismatch` error code. SEP-2243 gave that code as `-32001`, and the current Model Context Protocol specification uses `-32020`. A network intermediary, such as a proxy or load balancer, MAY reject the request with a 400 status code.